**One customer never got the text from our GoHighLevel workflow. Which skill in Workflow Builder for GoHighLevel finds out why?**

Use trace-contact. According to the listing for the Workflow Builder for GoHighLevel plugin in the Claude marketplace, this skill investigates a single person and covers four situations: the person did not get a message from a GoHighLevel workflow, did not enter the workflow, got stuck in it, or left it. Its description says to use it when someone asks why a contact or customer did not receive a text. Totals for a whole workflow, such as how many people entered, finished, replied or left, come from a different skill in the plugin, check-automation-results.